**Choosing a credential to continue another organization's conversation**

Where your code runs determines how to authenticate to the organization a Claude Code or Claude Agent SDK conversation came from. A CI job or server should use that organization's Workload Identity Federation settings, while a developer on a personal machine signs in to it. One of the organization's Developer API keys is the option when neither exists. Before any of these, unset keys or tokens that belong to another organization, because they can take priority. These steps address the 403 error raised for a conversation from another organization.